**Claude Science says it can't reach the database I asked about, and searching OpenAlex for papers fails as well. Doesn't it have access to all of these out of the box?**

Access depends partly on which plugins you have. Some Claude Science (beta) plugins look things up on public websites, and each covers particular sites. When Claude can't reach a site that a plugin covers, add that plugin. On Team and Enterprise plans, an Owner of the organization may have to add it before you can.

OpenAlex has one more possible cause. If Claude can't search it for papers, its site, `api.openalex.org`, may still be waiting to be allowed.